**Claude Code on the web: an introduction**

Claude Code on the web is a way to delegate coding tasks to Claude directly from a browser. Anthropic introduced it on October 20, 2025, in beta as a research preview for Pro and Max users. The feature has since been renamed cloud sessions.

The main difference from working in a local terminal is where the work happens. Tasks assigned through Claude Code on the web run on cloud infrastructure that Anthropic manages, and a user can hand Claude several of them. Anthropic presents this arrangement as a good fit for working through bug backlogs, making routine fixes and doing development work in parallel.

No terminal is needed to begin. A developer connects GitHub repositories, writes a description of what is needed, and Claude takes on the implementation. At launch, Anthropic pointed Pro and Max users to claude.com/code as the place to connect a first repository and start delegating.

A session is a single run of Claude working on delegated tasks. Every session gets its own isolated environment, and its progress can be tracked in real time. Delegation does not mean losing control: while Claude is still working through its tasks, the user can actively steer it and have it change course. A developer who notices from the progress tracking that a fix is heading in an unwanted direction can redirect Claude during the session, without waiting for it to finish.